A release engineer saved a token for the company's internal test-results service, and Claude uses it without trouble in the team's Slack channel. PR Steward, however, doesn't get the token, and he can't see why.

The token is saved in a Claude Tag bundle, which is a named set of access such as connectors and allowed domains. A bundle works only where it applies, and PR Steward has its own switch. PR Steward receives a bundle's credentials only when that switch is on.

To fix it, he opens **Organization settings > Claude Tag** on claude.ai, selects the **Bundles** tab under **Claude's access**, opens the bundle that holds the token, and turns on the PR Steward switch under **Where it applies**. For a bundle whose credentials PR Steward shouldn't have, that switch stays off.